**Holding teammates' changes to the same checks**

So that verification no longer depends on an author remembering to run it, the skills, rubrics and standards that one developer applies to their own work can be applied to everyone's pull requests. The condition, according to Delba de Oliveira's article of July 22, 2026, is that the developer's chain of Claude Code skills is already solid. A chain still in flux should wait, since each tweak would be visible to the whole team. She lists this option as running verification on every PR.